A Go struct carrying `jsonschema` tags, a Ruby class that subclasses `BaseTool`, an annotated Java class, a Zod schema in TypeScript and a Python function signature can each serve as the origin of a Claude API tool's schema. In these five SDK languages the developer does not need to write out the raw JSON Schema for the tool's inputs, since it is generated automatically. The feature that performs this generation is the Tool Runner, which is in beta.